`mcp-client-2026-11-21` is the beta header of the MCP connector, the Claude Platform feature that connects the Messages API to remote Model Context Protocol (MCP) servers. The header exists because the feature has beta status. An older version of the connector, identified as `mcp-client-2025-04-04`, is deprecated, so code that still carries that value relies on the deprecated version.